# Reading a Python worker script from the last line up

In Claude Managed Agents, a self-hosted environment (`config.type: "self_hosted"`) needs a worker, a process you run that executes the agent's tool calls on your infrastructure. This always-on worker uses the Anthropic Python SDK, and it is easiest to understand backwards.

```python
import asyncio
import contextlib
import os
import signal
from anthropic import AsyncAnthropic
from anthropic.lib.environments import EnvironmentWorker


async def main() -> None:
    environment_key = os.environ["ANTHROPIC_ENVIRONMENT_KEY"]
    environment_id = os.environ["ANTHROPIC_ENVIRONMENT_ID"]
    async with AsyncAnthropic(auth_token=environment_key) as client:
        worker = EnvironmentWorker(
            client,
            environment_id=environment_id,
            environment_key=environment_key,
            workdir="/workspace",
        )
        task = asyncio.create_task(worker.run())
        loop = asyncio.get_running_loop()
        for signum in (signal.SIGINT, signal.SIGTERM):
            loop.add_signal_handler(signum, task.cancel)
        with contextlib.suppress(asyncio.CancelledError):
            await task


asyncio.run(main())
```

**`await task` under `suppress`.** The loop in `.run()` continues until something cancels it, so cancellation is the expected exit and `asyncio.CancelledError` is swallowed.

**The signal handlers.** Both `SIGINT` and `SIGTERM` are routed to `task.cancel`. A cancelled worker halts the work item it is busy with and uploads changed memory files before it exits. Killing the process gives it no chance to do either.

**`asyncio.create_task(worker.run())`.** Wrapping the coroutine in a task gives the handlers something to cancel. Inside that task, `EnvironmentWorker` repeats three stages: poll, dispatch, execute tools. The polling is a long poll of Anthropic's work queue, opened from your side. Traffic is outbound-only, and Anthropic does not connect in to your network.

**The constructor.** It receives the client, the environment's ID, its key and a working directory, here `/workspace`.

**The client.** `AsyncAnthropic` authenticates with the environment key, passed as `auth_token`. The same value therefore appears twice, once on the client and once on the worker.

**The top of `main()`.** The key is read from `ANTHROPIC_ENVIRONMENT_KEY` and the ID from `ANTHROPIC_ENVIRONMENT_ID`.